**What is recorded when a signing key is permanently deleted**

A permanent deletion of a signing key is logged in the Claude Compliance API together with the details that identify the key. The record gives the name in `key_name` and the tagged ID in `signing_key_id`, states the `algorithm`, and reports in `key_backing_type` whether the key was `IN_MEMORY` or `CLOUD_KMS`. These deletions appear in the activity feed under the type `platform_signing_key_deleted`, which this request selects:

```
GET /v1/compliance/activities?activity_types[]=platform_signing_key_deleted
```